**My server only implements the 2026-07-28 MCP revision, but older clients keep sending GETs and session headers. How should it react?**

A Model Context Protocol (MCP) server supporting only Streamable HTTP revision 2026-07-28 SHOULD handle traffic from an older client in three ways:

- Answer HTTP GET or DELETE to the MCP endpoint with `405 Method Not Allowed`.
- Ignore an `Mcp-Session-Id` header on a request, and neither mint nor echo session IDs.
- Ignore a `Last-Event-ID` header, because streams are not resumable.

Note the difference in treatment: the two HTTP methods get an error status, while the two headers are simply disregarded. This traffic comes from mechanisms in versions `2025-03-26` through `2025-11-25` that revision 2026-07-28 does not contain.